**We don't want containers in the picture for this DOCA binary. Which skill in the NVIDIA DOCA plugin applies, and does it matter whether we run on the host or on the BlueField?**

Use `doca-bare-metal-deployment`. The Claude marketplace listing for the NVIDIA DOCA plugin describes this skill as covering a DOCA-linked binary that runs directly on the hardware, with no container or kubelet involved. Both locations are within its scope. One is host x86, where the host has a BlueField NIC connected over PCIe. The other is bare-metal on BlueField Arm. A binary launched on the x86 host and a binary launched on the BlueField's Arm side therefore fall under the same skill, provided that each runs without a container or kubelet.